`prefix_mismatch_behavior` decides what happens when a request to Claude Fable 5.2 (`claude-fable-5-2`) contains an invalidated thinking block. A block becomes invalid when content before it changes between requests: an earlier message is edited, `system` or `tools` is rebuilt, or the history is compacted on the client. With the default value, `"error"`, sending such a block back returns a 400 error. With the value `"drop_block"`, the API drops the block instead.